# How to change the currency of a Claude Pro, Max, or Ultra subscription

These steps apply to Claude Pro, Max, and Ultra plans bought on the web. People who subscribed through Claude for iOS or Claude for Android are billed directly by the Apple App Store or Google Play, and Anthropic doesn't issue their invoices.

## Before you start

Some existing subscribers pay in a currency that differs from the one (or ones) a new subscriber in the same region would be offered. If that describes your account, you switch by ending the current subscription and buying a new one.

## Steps

1. **Mark the plan to cancel at the end of the current term.** A subscription renews automatically until you cancel it, monthly on a monthly plan and once a year on an annual plan.
2. **Wait for the term to end.** The cancellation request is only the first part. The term has to finish before you move on.
3. **Purchase a new Pro, Max, or Ultra plan.**

## What you get

The new plan uses the same currency, or the same set of currency options, that new subscribers in your region get. Your choice is whatever a first-time buyer in your region would have.

## What stays the same

Invoices you already received remain as they were issued, because Anthropic can't edit or reissue an invoice after the fact. After each charge on the new plan, the invoice is emailed to your billing email address under the subject line "Your receipt from Anthropic." You can also open it in your Claude account: go to Settings > Billing, find the Invoices section, and click "View" next to the invoice.